Nadia owns a bakery and has never designed a web page. She worries that an interactive tool for choosing her menu's look will open blank, leaving her to guess a value for every control before anything appears.

The playground skill in Anthropic's claude-plugins-official repository guards against this. It builds playgrounds, single HTML files with controls, a live preview and a prompt to copy back into Claude, and it requires two things of their starting state. The first is sensible defaults, so that the playground looks good on first load. The second is 3-5 named presets, each of which snaps all controls to a cohesive combination. The skill lists having no defaults or presets as a common mistake, because the playground then starts empty or broken. Nadia can pick a preset, view the result, and adjust individual controls from there.